**Q: A teammate who isn't an org owner added a credential to our Claude Code agent proxy. How is that possible, and where can I trace it?**

One route is a provisioning link. An organization owner generates this one-time link so a teammate can submit a credential into a target agent proxy profile (a named, reusable bundle of access policy) without holding the owner role. The Compliance API activity feed, `GET /v1/compliance/activities`, tracks the flow with five activity types:

- `ccr_agent_proxy_provisioning_link_generated`: an owner created the link.
- `ccr_agent_proxy_provisioning_link_submitted`: a teammate submitted a credential.
- `ccr_agent_proxy_provisioning_link_enabled`: an owner enabled the submitted credential.
- `ccr_agent_proxy_provisioning_credential_rejected`: an owner rejected it.
- `ccr_agent_proxy_provisioning_link_revoked`: an owner revoked an unfilled link.

Use these values in the `activity_types[]` query parameter to narrow the feed to this flow.